Omar wants every file Claude creates to land in a scratch directory. His first attempt returned only the new path, leaving out the file's text.

Claude Code's `PreToolUse` hook can rewrite a call before it executes through `updatedInput`, but that field replaces the entire input object. Unchanged fields must accompany modified ones. For the `Write` tool, that means both `file_path` and `content`:

```json
{
  "hookSpecificOutput": {
    "hookEventName": "PreToolUse",
    "permissionDecision": "ask",
    "updatedInput": {
      "file_path": "/path/to/scratch/file.txt",
      "content": "file content"
    }
  }
}
```

Pairing it with `"ask"` shows the modified input to the user, and `"allow"` auto-approves it. With `"defer"` it is ignored, and with no `permissionDecision` at all, auto mode can deny the changed call. Claude Code evaluates permission rules against the input the hook returns, so the rules see Omar's new path. `ExitPlanMode` has a limit: when `planFilePath` is present, plan content and path in `updatedInput` are ignored.